"I keep hearing that I should use AI, but I don't want it to pull me away from why I became a teacher," a middle school science teacher tells a colleague. He wants usable skills that help his students learn, and he is wary of training that ignores what educators care about.

The Claude Academy course "AI Fluency for pK–12 educators" addresses both concerns. It helps pK-12 educators build practical AI fluency, and it is organized around a model called the 4D Framework. The course is designed so that educators support student learning while staying true to their mission and values. He can find it in the Claude for K-12 collection on Claude Academy, where it is listed under "Start here."